**Debugging notes: a shell script that filtered Claude Managed Agents events by the wrong names**

A developer wrote a CLI script to explain why a Claude Managed Agents (beta) session had gone idle. The draft used these options on the event listing:

```
--types session.status_idled --order desc --limit 1
```

It has three naming mistakes. The value `session.status_idled` is the webhook that fires on every transition to idle, whatever the cause; the event type to filter on is `session.status_idle`. The CLI also has its own names for two options: the type filter is `--type` and the count is `--max-items`. The corrected options are:

```
--type session.status_idle --order desc --max-items 1
```

The same three settings are spelled differently elsewhere:

| Setting | Base name | curl | CLI | C# and Go |
| --- | --- | --- | --- | --- |
| Event type | `types` | `types[]` | `--type` | `Types` |
| Sort order | `order` | `order` | `--order` | `Order` |
| Count | `limit` | `limit` | `--max-items` | `Limit` |

With the fix in place, the script reads `stop_reason` on the one event returned. A `stop_reason.type` of `requires_action` means the session waits on the developer's side, and `stop_reason.event_ids` names the events involved.

This developer runs a self-hosted sandbox, which adds a case the script should allow for. There, an `agent.tool_use` event can be waiting for the developer's own sandbox to send back the tool's result.